An IT administrator is connecting company tools for the legal team and wants to know which ones a supplier paperwork check will use, and in what order. The vendor-check skill in Anthropic's Legal Productivity Plugin (anthropics/knowledge-work-plugins) searches all available connected systems in a stated priority order. CLM, short for Contract Lifecycle Management, comes first. CRM comes second, then email, then documents (Box, Egnyte and SharePoint are given as examples), and finally chat (Slack and Teams are the examples). Each system is searched only if it is connected. If the administrator has linked only email and SharePoint so far, those two are searched, and the report lists the unconnected systems under sources unavailable.